`/draft-response`, the skill for drafting customer-facing replies in Anthropic's customer-support plugin, treats a frustrated or escalated customer as a relationship stage of its own, next to new and established customers. It asks for four adjustments at this stage: extra empathy and acknowledgment, urgency in response times, concrete action plans with specific commitments, and shorter feedback loops.